Rosa runs a small bakery and already uses Claude to draft supplier orders and weekly menus. Lately she has been getting messages that look almost right but feel off, and she wants a way to check them without leaving the chat window she keeps open all morning.

The Claude marketplace lists a plugin for this purpose: Norton, under the tagline "Verify scams from web & email". According to Norton's listing, the plugin brings real-time, AI-powered scam detection directly into conversations with Claude, and it is backed by the Norton Genie AI assistant. Because the detection runs inside the conversation, Rosa can raise a doubtful message where she is already chatting. To set it up, she opens the Norton page at claude.com/marketplace/plugins/norton and selects "Add to Claude", which opens in a new tab.